**Reference card: Claude fallback models, listed by destination**

This card starts from the model that receives a refused request and names the models that may hand work to it. Those pairings bind entries in a `fallbacks` list and retries that redeem fallback credit with a credit token.

| Destination | Permitted when the requested model is |
| --- | --- |
| `claude-opus-4-8` | Claude Fable 5.2, Fable 5.1, Fable 5, Opus 5.6, Opus 5.5, Opus 5 |
| `claude-opus-5` | Claude Fable 5.2, Fable 5.1, Fable 5, Opus 5.6, Opus 5.5 |
| `claude-opus-5-5` | Claude Opus 5.6 |
| `claude-fable-5-1` | Claude Fable 5.2 |
| `claude-sonnet-5` | Claude Sonnet 5.6, Sonnet 5.5 |
| `claude-sonnet-5-5` | Claude Sonnet 5.6 |

Claude Opus 5 has a single destination, `claude-opus-4-8`. The two Sonnet models stay within the Sonnet family.

*Your own retry on Claude Opus 4.8.* With no `thinking` field, this model runs without thinking. To keep thinking, put `thinking: {"type": "adaptive"}` on the first request and on the retry, because a field added only at retry time fails the credit token's match. Claude Opus 4.8 also lacks per-message effort. Drop that message when you send no token, and leave it in when you send one. Should the retry return a 400 error for the message, send it again without the message and without the token.

*Your own retry on Claude Sonnet 5.* This model doesn't support `system` messages within `messages`, and it lacks per-message effort. If the refused request had either kind of message, leave it out of the retry and send no credit token. The `system` messages you omitted still belong in your conversation history.